Diego, a student building a timetable assistant in Rust, has fetched his server's tool list and wonders what to do with it before asking Claude anything. His first plan was to reshape the list afresh inside every question handler.

The Rust client in the official Model Context Protocol (MCP) tutorial, version 2026-07-28, does the conversion at connection time. The list returned by the rmcp crate's `list_all_tools` is held in `rmcp_tools`. At the end of `connect_to_server`, the client's own `convert_tools` function turns it into the form used in model requests, and the result is stored with the active session:

```rust
self.tools = convert_tools(&rmcp_tools);
self.session = Some(session);
Ok(())
```

Both are fields of the `MCPClient` struct. `tools` is a `Vec<ToolDefinition>`, where `ToolDefinition` is a tool as the Claude Messages API declares it. `session` is an `Option` that stays `None` until a connection succeeds.